One terabyte is the total amount of uploaded file storage that an organization gets on Claude Platform, and 500 MB is the ceiling for any single file within it. A team planning to upload a library of PDFs for Claude should check both figures: a 300 MB document fits under the per-file maximum, while the whole collection has to stay within the organization's 1 TB. These caps belong to the Files API.